**Q: I assumed a content company like Copy.ai would treat security as an afterthought when choosing a model. Did it?**

Not according to its co-founder. In Anthropic's case study, Chris Lu of Copy.ai said, "Security and responsible AI were first and foremost when we chose AI technology, and Claude's robust features have consistently exceeded our expectations." His reasoning centered on client trust: customers choose to put their brand information into Copy.ai's systems, and he said the company recognizes how much trust that represents. Lu also stated, "We take security and ethics extraordinarily seriously." Copy.ai, a go-to-market AI platform, was using the Claude 3 models at the time.